**Q: I'm writing my first Model Context Protocol (MCP) server in Go. What does the function that actually runs a tool have to look like?**

In the MCP Go SDK (`github.com/modelcontextprotocol/go-sdk/mcp`), that function is the tool handler, and it is responsible for executing the tool's logic. A weather server's forecast handler looks like this:

```go
type ForecastInput struct {
	Latitude  float64 `json:"latitude" jsonschema:"Latitude of the location"`
	Longitude float64 `json:"longitude" jsonschema:"Longitude of the location"`
}

func getForecast(ctx context.Context, req *mcp.CallToolRequest, input ForecastInput) (
	*mcp.CallToolResult, any, error,
) {
	// tool logic
}
```

It takes three parameters: a `context.Context`, a `*mcp.CallToolRequest`, and a typed Go struct holding the tool's arguments. The handler reads those arguments as ordinary fields, such as `input.Latitude` and `input.Longitude`. It returns three values: a `*mcp.CallToolResult`, an `any`, and an `error`.